To keep track of what works where, a developer of a pottery studio app drew up a spreadsheet: Claude models down the side, cloud platforms across the top, a tick wherever glaze test photos could be analyzed. Filling in the cells is taking a long time.

The model axis is unnecessary. Vision, the feature that lets Claude interpret images, is listed for all models on every supported platform. The real differences between platforms are these:

- **Image sources:** Amazon Bedrock, Amazon Bedrock (bedrock-runtime) and Claude Models on Google Cloud (Google managed) accept base64 only.
- **Size:** both Bedrock platforms cap a Messages API image at 5 MB (base64-encoded) with a lower total request size, and the Google managed offering has a lower request size limit than the Claude API's.
- **APIs:** bedrock-runtime, the Google managed offering and Microsoft Foundry list only the Messages API; the other four platforms add Claude Managed Agents.